`process_query` is the method that drives the conversation in the Python chatbot client from the Model Context Protocol (MCP) client tutorial, 2026-07-28 version, built on Python MCP SDK 2.4.0 or higher. It sends the stored messages to Claude (`claude-haiku-5-5`) through the Messages API and loops for as long as Claude asks for tools. On every round it replays the assistant message exactly as returned, thinking blocks included, and answers all of that message's `tool_use` blocks (Claude's tool requests) in one user message. The Messages API rejects a conversation in which the two do not line up.

```python
self.messages.append({"role": "assistant", "content": response.content})
self.messages.append({"role": "user", "content": tool_results})
```